**Which `cma-sandboxes` settings decide when pods stop and how many sit waiting? I'm sizing a cluster.**

Two settings of this Claude Managed Agents (beta) Helm chart matter for that:

- `sandbox.idleTimeout` is the idle time that a session is allowed before its pod stops. The default is 30 minutes.
- `sandbox.warmPoolSize` is the size of the warm pool, the pods held ready for new sessions. The default is two.

The warm pool depends on where you run. The chart maintains it on Amazon EKS and other clusters, but not on Google Kubernetes Engine (GKE). With defaults on EKS, count two waiting pods in addition to the pods assigned to sessions; on GKE, leave those two out of the estimate.